Someone who oversees how an organization uses Claude Platform has a different job from the developer who writes prompts and defines tools. The job consists of administration and governance, and the platform points to three interfaces for it. One of them is the Admin API, another is the Usage and Cost Analytics API, and the third is the Compliance API.